The team behind a game-localization pipeline wrote a watcher with a single way out: it exits once the agent finishes its turn with every background job closed. They ask what should happen when the session itself is terminated partway through. The pipeline uses Claude Managed Agents (beta) with dynamic workflows, where the agent starts runs for work with many pieces. The watcher needs a second exit on `session.status_terminated`, taken whether or not run IDs remain in its set of open runs. A run ended by the session being archived or terminated gets no ending notice and no agent turn; `session.status_terminated` follows instead. In Python, where `open_runs` tracks unfinished runs and `stream` is the session's event stream:

```python
for event in stream:
    match event.type:
        case "session.status_idle":
            if not open_runs and event.stop_reason.type == "end_turn":
                break
        case "session.status_terminated":
            break
```